A tunnel client that logs `certificate signed by unknown authority` sends you to the forward proxy procedure for MCP tunnels in Claude Enterprise. Begin at the step **Choose what the forward proxy inspects** and work forward. On reaching **Continue the deployment**, pick the case for a running stack. The setup component can log the identical message, and then the case for a failed setup applies, so note which log the line came from.